After trimming two lines from a proposed order of lenses and cleaning cloths, an optician tells Claude, "That list looks right." He expects the order to go straight to his supplier, and Claude asks him for another yes first.

This is how the restock skill in Anthropic's Small Business plugin is written. It tells Claude not to send a purchase order (PO) or a vendor email without the owner's approval, because "one spends money, the other spends goodwill." It also tells Claude not to treat approval of the buy list as approval to send. The skill's phrase is "Two gates, two decisions."

Approving the list only settles what to order. Before sending, Claude is told to state the vendor, the line items and the total, then wait for an explicit yes on the PO and the email.